**I read that Claude's async tools qualify for zero data retention, so I figured HIPAA eligibility comes along with it. Correct?**

No, the two statuses are separate, and async tools hold only one. On the Claude Messages API, async tools are eligible for zero data retention (ZDR), with restrictions that apply to Covered Models, but they are not HIPAA eligible.

This data handling status applies to `/v1/messages` requests that include the wait tool or tool results with `status: "running"`. The wait tool is the one your application declares in `tools` so Claude can pause until a result arrives, and a running result is the `tool_result` block that keeps a slow call open. A request with either one falls under the status.